**After gateway sign-in, does Claude Code use anything from the local managed settings?**

Yes, three groups of values. In Claude for Government, where the Claude Code command-line tool is in early access, the organization's settings replace the policy in the device's managed settings once a user signs in through the gateway. Claude Code still reads these from the device:

- the sign-in keys `forceLoginMethod` and `forceLoginGatewayUrl`
- any `env` variables that the organization's settings leave unset
- the keys Claude Code reads from every admin source

The sign-in keys look like this in a `managed-settings.json` file:

```json
{
  "forceLoginMethod": "gateway",
  "forceLoginGatewayUrl": "https://<claude-for-government-host>/gateway-api"
}
```

Hooks and permission rules in that file are among the policy that the organization's settings replace.